From a phone, a person can ask Claude in any conversation to build a doc, deck or other output, and then view the result full screen through the Artifacts tab. Three tasks have to wait for desktop or web: typing into or rearranging the work directly, leaving comments on it, and changing who it is shared with. This split between mobile and desktop or web applies to Claude's artifacts, the standalone outputs a user creates with Claude.